Hours into migrating a reporting service, Daniel finds that his Claude Code session has no room left for more conversation. He is halfway through the second of four stages and fears he must explain the project again from nothing.

He has run out of context, and Claude Code offers two commands:

```
/compact
/clear
```

`/compact` summarizes the earlier conversation to free up space, which suits his position in the middle of a stage. `/clear` starts fresh, but CLAUDE.md (the project file with build commands, architecture, and conventions) and his settings stay loaded.

For a long job like this one, the recommended habit is to break the work into steps and run `/clear` between phases. Daniel can compact now, finish stage two, and clear before he begins stage three.